**Is there a push notification for when a user's stored credentials go away or stop working? I'd hate to poll for it.**

Yes, subscribe to webhooks. Claude Managed Agents (beta) emits events for lifecycle changes to vaults, which are collections of an end user's credentials, and to the credentials inside them. These include:

| Event | Meaning |
| --- | --- |
| `vault.archived` | A vault was archived. |
| `vault.deleted` | A vault was deleted. |
| `vault_credential.archived` | A credential was archived. |
| `vault_credential.deleted` | A credential was deleted. |
| `vault_credential.refresh_failed` | An `mcp_oauth` credential could not be refreshed. |

The last one covers an invalid refresh token or an irrecoverable error from the OAuth server. These five are not the complete set of webhooks on offer.